`get_bearer_token_provider`, from the `azure.identity` Python package, builds the token provider that Anthropic's Python SDK uses for Microsoft Entra ID authentication to Claude in Microsoft Foundry. It takes a `DefaultAzureCredential()` and the value `"https://ai.azure.com/.default"`, and the result goes to `AnthropicFoundry` as `azure_ad_token_provider`.

```python
from anthropic import AnthropicFoundry
from azure.identity import DefaultAzureCredential, get_bearer_token_provider

token_provider = get_bearer_token_provider(
    DefaultAzureCredential(), "https://ai.azure.com/.default"
)

client = AnthropicFoundry(
    resource="example-resource",
    azure_ad_token_provider=token_provider,
)

message = client.messages.create(
    model="claude-opus-5-6",
    max_tokens=1024,
    messages=[{"role": "user", "content": "Hello!"}],
)
print(message.content)
```

Swap `example-resource` for your own Foundry resource name. When the deployment has a custom name, put that name in `model` in place of `claude-opus-5-6`.